Halfway through drafting a grant proposal in Claude Duet for Mac, a freelance writer decides to move from Pro to Max. He searches the app for a checkout screen and finds no place to enter payment details.

Purchases don't take place inside the Mac app. Plans and usage credits are bought on the web, and Claude Duet for Mac opens claude.ai for the user so the purchase can be made there. Being sent out of the app to claude.ai is therefore the expected behavior, whether he is buying a plan or usage credits.

Max is one of the plans on which the app is available, along with Pro, Ultra, and Team, and Enterprise in the private beta.